**Q: We tested a multi-turn support bot on one Claude model and plan to upgrade. Will the new model hold on to the same reasoning from earlier turns?**

Don't assume it will. With Claude's thinking feature, the reasoning comes back in thinking blocks, and which of the earlier blocks are kept in a conversation depends on the model. No single rule covers every Claude model, so check the behavior of the exact model you're moving to before you carry over assumptions from your tests.

Your side of the exchange stays the same. Send each assistant turn back exactly as the Claude API returned it, with its signatures and any `redacted_thinking` blocks. A thinking block that was edited, reordered or dropped from a run of blocks, in any assistant turn, causes a 400 `invalid_request_error`.